**Showing that a tool stays inside its own system**

Lucia develops a Model Context Protocol (MCP) server for a community library. Her catalogue tool touches only the library's own records and never reaches outside parties, and she would like clients to be told so.

`openWorldHint` carries that message. It is part of `ToolAnnotations`, the optional object in a tool's `annotations` field, in MCP specification version 2026-07-28. A value of `true` means the tool may interact with an "open world" of external entities. A value of `false` means the tool's domain of interaction is closed. Because the default is `true`, leaving it out would describe her tool as possibly reaching external entities, so she sets it:

```json
"annotations": {
  "openWorldHint": false
}
```

As with all tool annotations, the value isn't guaranteed to be accurate, and clients should never make tool use decisions from it when the server is untrusted.